**Q: My Claude batch has ended. How do I get the outputs in TypeScript, and how can I tell which answer goes with which prompt?**

Await `client.messages.batches.results()` with the batch's `id`, then walk through what it returns using `for await`. Here `client` is an `Anthropic` instance from `@anthropic-ai/sdk` and `messageBatch` is the object returned when you created the batch:

```typescript
for await (const result of await client.messages.batches.results(
  messageBatch.id,
)) {
  console.log(result.custom_id, result.result.type);
}
```

Notice the two awaits: one on the call and one on the loop. Every result from the Claude Message Batches API carries the `custom_id` that you gave the original request, and that label is how you pair an answer with its prompt. The `result.result.type` value tells you what happened to the request: `succeeded`, `errored`, `canceled` or `expired`.